Run this command in a repository with no worktree customization:

```bash
claude --worktree feature-auth
```

The result is a fresh working directory that contains only the files git tracks, branched from the repository's default branch. It appears beneath `.claude/worktrees/` at the repository root. That combination of location, base branch and tracked-only checkout is what Claude Code does by default whenever it creates a worktree for an isolated session, and it stays in effect until you configure something different.